**If we turn off Access Transparency, I assume the transparency log gets wiped and starts fresh if we come back. Correct?**

That assumption is mistaken, because nothing gets deleted. After your organization stops using Access Transparency, its transparency log (beta) can still be read and verified through the same Compliance API endpoints, so continue verifying it as you did before.

Re-enabling Access Transparency later resumes the same log instead of creating another. Consistency proofs, which show that a newer checkpoint extends an older one with earlier entries unchanged, span the period when the feature was off. A checkpoint saved before the gap can therefore be checked against one published after it.